Before removing an encryption key from AWS KMS, Google Cloud KMS, or Azure Key Vault, check whether a Claude Platform workspace uses it, since deletion can't be reversed. Disabling or revoking leaves a path back: Anthropic can decrypt the protected data again after the key is re-enabled or Anthropic's access to it is restored, and not before. These rules govern the customer-managed key (CMEK), available through Enterprise Data Controls or through Enterprise Frontier Safeguards, a beta offering.